An engineering manager at a logistics startup keeps a text file of prompts he pastes into Claude: one for morning status rounds, one for reviewing code, another for writing up outages. The file keeps growing, and he wants a ready-made starting point for this kind of work.

The Engineering plugin for Claude covers that ground. It streamlines engineering workflows, including standups, code review, architecture decisions, incident response and technical documentation. It works with a team's existing tools or standalone, so he can begin before connecting anything. He adds the plugin in Claude Cowork and uses its skills, such as `/system-design` for designing systems, services and architectures, or `/architecture` for architecture decision records. If an admin manages plugins at his company, the plugin may not be available to him yet.